Owen has two jobs on a Friday afternoon. He is halfway through a refactor with Claude Code on his workstation and has to leave, and he also wants three small fixes made in a repository he has never cloned.

These call for different Claude Code features, both reachable at claude.ai/code. The refactor fits Remote Control, which is for when you're in the middle of local work and want to keep going from another device. The session keeps executing on the workstation, which must stay on, while Owen steers it from his phone.

The three fixes fit cloud sessions, which run on cloud infrastructure. A cloud session is the choice for starting a task without any local setup, working on a repo you don't have cloned, or running multiple tasks in parallel, and Owen's fixes match all three.